**Q: Observe mode is a dry run, so trying an org-wide Claude Approvals rule that uses Code Review costs nothing, correct?**

That assumption is wrong. If a rule in your organization policy uses Code Review or a custom classifier, you can be billed for runs in every repository that the rule matches, even in observe mode. The `mode: observe` line means the **Claude Approvals** check shows what the rules would decide rather than enforcing them, and it doesn't exempt those runs from billing.

The organization policy is the `.claude/approvals.yml` in your `claude-config` repository, so look at the rule's `paths` before you merge. A pattern such as `"org:**"` matches every file of every repository, while `"org:web-*/src/**"` matches only the top-level `src` folder of repositories whose names start with `web-`.